# How to read one campaign's results with the commerce-agents merchant agent

These steps follow the marketing-campaigns skill of the merchant agent in anthropics/commerce-agents, which sets out how Claude is to review a campaign for an operator (the staff member using the agent).

1. **Fetch current figures.** Spend, revenue, return and status come from `get_campaign_performance`, called in the present conversation.
2. **Establish the goal.** The figures are measured against the goal the operator stated. If none has been given, Claude is to ask what the campaign was for before it describes the campaign as good or bad.
3. **Check whether there is enough to read.** A campaign with a short window or thin spend is reported as too early to read, and also too early to reallocate budget on. The report includes the date when the campaign becomes worth reading, worked out from the campaign's dates and the local time Claude was given.
4. **Label attributed revenue.** This number is presented as the channel's claim about what it drove. Where that caveat would change the conclusion, it is stated.
5. **Read return according to the campaign's shape.** For an acquisition campaign, compare attributed revenue with spend. For a retention send, compare what the audience did afterwards with its usual rate.
6. **Handle a missing baseline.** The numbers sometimes contain no usual rate for a retention audience. In that case the instruction is to say that the send's effect cannot be separated from what the audience would have done anyway.